A finance team that has already linked Claude to its data providers may need more than access to those providers. Connecting to financial data tools is one level of capability, and the expanded services that go beyond it are offered under the name Claude for Financial Services. An investment team pulling company financials from Daloopa through a connector, for example, would look to this offering when it wants services in addition to that connection.